Refresh tokens stored in a profile by `ant auth login`, the interactive sign-in of the Anthropic CLI, eventually hard-expire. Their lifetime doesn't slide with use, so regular activity does not extend it. When a profile that used to work starts failing authentication against the Claude API, sign in again before debugging anything else:

```sh
ant auth login
```